Jonas, a marketplace volunteer, notices that a plugin meant to follow its author's releases hasn't moved in months, and no error ever appeared. He later hears that the author renamed the repository.

The quiet hold matches how the `bump-plugin-shas` GitHub Action in anthropics/claude-plugins-community treats entries flagged `releases-only`, which bump only to the latest published GitHub release. When there is no published release, GitHub returns HTTP 404; the action holds the pin quietly and records the entry in `skipped`, its JSON array of `{name, reason}`. Any other lookup failure, such as a rate limit or transport error, causes a loud per-entry skip that names the HTTP status. A private or renamed upstream returns a masked 404, indistinguishable from having no releases, so it too is held quietly. Jonas can find such entries by reading `skipped`.